**Which stream events do I listen for to follow a tool call in the Claude Agent SDK?**

Three event types cover it, in both Python and TypeScript, once partial messages are enabled (`include_partial_messages` or `includePartialMessages`):

- `content_block_start` marks the tool beginning.
- `content_block_delta` with a delta type of `input_json_delta` carries chunks of the tool's input.
- `content_block_stop` marks the tool call as complete.

Text blocks use the same three event types, so check the inner type: a tool's start event has a `content_block` of type `"tool_use"`, and text deltas have type `text_delta`. One exception applies when a stream is cut off mid-message. An open tool call gets no `content_block_stop`, so if `message_stop` arrives while its block is open, treat the input as incomplete.